For Claude Fable 5.2 on the Claude API, effort levels of `high` and above mean that thinking precedes almost every reply. Effort sets how many tokens Claude spends on the whole response, including how often it thinks, and thinking is the work done before the answer. "Almost every" leaves room for exceptions: an occasional Claude Fable 5.2 reply at these levels can still arrive without thinking.